**Q: I assumed the CockroachDB plugin for Claude Code is purely a query-writing helper, with nothing about upgrades or running the cluster itself. True?**

That assumption is mistaken. The CockroachDB plugin has an operations and lifecycle domain among its skills, and that domain covers cluster provisioning, maintenance, upgrades and health reviews. It is one of 9 operational domains across which the plugin's 22+ structured skills are organized. Managing clusters also appears in the one-line summary on the plugin's marketplace listing, next to exploring schemas, writing SQL and debugging queries, so cluster operations are part of its stated scope along with query work.